**I supervise a law school clinic, and I never have every case matched to a new student by the end of term. Will the handoff summary in Anthropic's legal-clinic plugin show me which ones are still open and which will be pressing right away?**

It shows both. The cohort summary template of the `/semester-handoff` skill, in the claude-for-legal repository, has a section headed "Unassigned" that lists each case whose incoming student is still marked "TBD". The professor assigns those before the next semester.

A separate section, "Deadlines within 30 days of semester start", is pulled from the clinic's `deadlines.yaml` file. The template describes those as "the cases the new cohort hits running".